A redeploy, which starts the old release of self-hosted Claude Managed Agents on the migrated database, is the rollback method to try when you aren't sure which one applies. An old release that refuses the migrated database leaves it unchanged. The other method, restoring your database backup, therefore remains available after the refusal.